No paid voice is used for narration until the user has approved what it costs; without that approval, the default is a voice that is free and local. This is how voicing works in the Video Creation Skills plugin, according to its entry in the Claude plugin marketplace, where it is described as a way to have Claude make branded, narrated videos.